Chatbot disclosure to minors and training data disclosure are both subjects of US state AI disclosure laws, according to the Product Legal Currency Watch in Anthropic's claude-for-legal product-legal plugin (current as of May 2026). The first is addressed by Nebraska LB 525 and the second by California AB 2013, and the list notes there are others. FTC guidance on deceptive claims and AI-generated content is flagged alongside them as needing a check of where it currently stands.